**Q: I use Claude Code with a screen reader. When I delete a whole word or line with a shortcut, can it tell me what I removed?**

Yes, when Claude Code runs in `--ax-screen-reader` mode. Version 2.1.218, released July 22, 2026, added screen-reader announcements of the deleted text for word and line deletions. Five shortcuts were covered:

- `Option+Delete`
- `Ctrl+W`
- `Cmd+Backspace`
- `Ctrl+U`
- `Ctrl+K`

The announcements belong to `--ax-screen-reader` mode, so make sure that mode is on and that your Claude Code version is 2.1.218 or later.